Passing no identifiers at all is a valid way to serve a claimed work item in self-hosted Claude Managed Agents (beta), provided the environment holds `ANTHROPIC_WORK_ID`, `ANTHROPIC_SESSION_ID`, `ANTHROPIC_ENVIRONMENT_ID` and `ANTHROPIC_WORK_SECRET`. The fallback applies to each value separately, so you can pass some and leave out the rest. The method with this behavior is `handle_item()` on `EnvironmentWorker`, whose Python parameters are `work_id`, `session_id`, `environment_id` and `work_secret`. For `handleItem()` in TypeScript they are `workId`, `sessionId`, `environmentId` and `workSecret`; for `HandleItem()` in Go, `WorkID`, `SessionID`, `EnvironmentID` and `WorkSecret`.